Invoice work such as searching, creating, finalizing, paying, applying credits and downloading a PDF has matching tool names in one Claude marketplace accounting plugin, which also has a tool for listing bills:

```
list_invoices
search_invoices
get_invoice
create_invoice
update_invoice
delete_invoice
pay_invoice
finalize_invoice
apply_credits_to_invoice
download_invoice_pdf
list_bills
```

The first ten names in this block concern invoices and the last one concerns bills. They come from the tool list of Jaz Accounting, whose page is at claude.com/marketplace/plugins/jaz-accounting.